Improving an AI agent can be organized as a loop of five steps: instrument, trace, evaluate, iterate and validate. A Claude marketplace plugin is described in its listing as supporting that whole loop, with skills that trace agents, evaluate them and improve them using MLflow, the open-source platform for observability and evaluation. The plugin's name is MLflow Skills, and it needs MLflow 3.8+ to work.